A core facility manager runs a Vi-CELL XR, a CLARIOstar and a Bio-Rad CFX, and she wants to know whether one tool could standardize the output of all three. The instrument-data-to-allotrope skill, part of the bio-research plugin in Anthropic's knowledge-work-plugins GitHub repository, converts lab instrument files to Allotrope Simple Model (ASM) JSON or flattened CSV. It names its key supported instruments by category:

- Cell counting: Vi-CELL BLU, Vi-CELL XR, NucleoCounter
- Spectrophotometry: NanoDrop One/Eight/8000, Lunatic
- Plate readers: SoftMax Pro, EnVision, Gen5, CLARIOstar
- ELISA: SoftMax Pro, BMG MARS, MSD Workbench
- qPCR: QuantStudio, Bio-Rad CFX
- Chromatography: Empower, Chromeleon

All three of her instruments appear. SoftMax Pro is listed twice, under plate readers and under ELISA. These are only the key entries, so for anything else she would open `references/supported_instruments.md`, which holds the complete list along with the Vendor enums.